**Bringing in an MCP server's tools without rewriting `tools`**

Midway through a task, an agent needs an issue tracker that is reachable through the Claude API's MCP connector. Editing the `tools` that earlier requests sent can invalidate thinking on models with preserved thinking, so the server is appended to the conversation. A system message carries a `tool_addition` block that defines the server's `mcp_toolset`. One beta header is not enough for this request: pair `inline-tools-2026-09-15` with either `mcp-client-2026-11-21` or `mcp-client-2026-09-15`, on a platform that supports them.